**The Claude in Chrome "Enabled by default" switch in VS Code**

"Enabled by default" is a Claude in Chrome switch whose scope grew in Claude Code 2.1.287, released October 1, 2026. In VS Code, the switch began connecting the editor's own sessions as well. Being connected this way did not remove the permission step: those sessions still ask before browser actions.